A firmware developer relies on build tools installed on his workstation and on a test server reachable only from the office network. Reading about Claude's coordinated parallel work on launch day, he asked whether it could run on his own computer.

At the September 17, 2026 beta launch of redesigned Claude projects in Claude Code, it could not yet. Threads, the sessions that do a project's work, ran in the cloud. Anthropic said that running them on the user's machine, alongside local tools and code and behind the user's network, was coming very soon. That planned option described his setup, with its workstation tools and internal server, but on that date it was an announced plan and cloud threads were what the beta offered.